**Is there an expiry time for the Skill's environment?**

*Our users sometimes step away mid-session and come back later. Before I try to pick up where a Skill left off, can I see when its environment runs out, or must I guess?*

You can read it from the response. When a Claude Messages API request uses Agent Skills, the Skills run in a code execution container, and the response has a `container` object describing it. That object carries two useful values: the container's `id` and its `expires_at` timestamp.

In the Anthropic Python SDK, the ID is `response.container.id`. Store it together with `expires_at`. The ID is what you place in a later request's `container` object to reuse the same container, and the timestamp tells you when that container expires.